**When are the MCP Governance Working Group's office hours? If there aren't any soon, I'll just post my question as a GitHub Discussion on the spec repo.**

The Model Context Protocol (MCP) Governance Working Group runs no office hours of its own, and a Discussion is the wrong place for your question, because Discussions in the specification repository are reserved for meeting notes. The group's notes belong in a category named `Meeting Notes - Governance WG`, which is to be created during charter setup. For open Q&A you have two options: ask in the `#governance-wg` channel on Discord, or bring the question to the project-wide Core Maintainer office hours.